**Q: My stock-lookup function finished running for a Claude Managed Agents session. What do I send from PHP so the agent gets the answer, and how is it matched to the call?**

Send a `user.custom_tool_result` event to the session. The match is made by `customToolUseID`, which takes the ID of the `agent.custom_tool_use` event that requested the tool. The output goes in `content` as a text block:

```php
// $event is the agent.custom_tool_use event
$client->beta->sessions->events->send(
    $session->id,
    events: [
        [
            'type' => 'user.custom_tool_result',
            'customToolUseID' => $event->id,
            'content' => [['type' => 'text', 'text' => '17 units in stock.']],
        ],
    ],
);
```

One check belongs before the function runs at all: look at the event's `evaluated_permission`. Confirm an `ask` before running the tool, and never run or answer a `deny`. The method lives in the PHP SDK's beta namespace.